**Owkin connector for Claude: how many tools, and what are they called?**

Eight. The Owkin connector, which currently powers the HistoPLUS agent for H&E slides from the TCGA database, lists these tools on its Claude marketplace page:

- `list_cell_types`
- `list_cohorts`
- `features_description`
- `filter_slides`
- `get_histomics`
- `display_slide_thumbnail`
- `survival_analysis`
- `histoplus_help`

All eight names are lowercase with underscores. Two begin with `list_` (`list_cell_types` and `list_cohorts`), two refer to slides (`filter_slides` and `display_slide_thumbnail`), and one, `histoplus_help`, carries the name of the HistoPLUS agent. The listing gives the tools by name only, without parameters or individual descriptions.